`defer_loading` can differ from tool to tool inside an allowlisted `mcp_toolset`, one that disables a Model Context Protocol (MCP) server's tools by default. The option withholds a description from the model initially. For the Claude Messages API's beta MCP connector:

```json
{
  "type": "mcp_toolset",
  "mcp_server_name": "google-calendar-mcp",
  "default_config": {"enabled": false, "defer_loading": true},
  "configs": {
    "search_events": {"enabled": true, "defer_loading": false},
    "list_events": {"enabled": true}
  }
}
```

`search_events` overrides the deferral. `list_events` sets no value of its own and inherits `defer_loading: true`. Every other tool stays disabled.